Upload, validation and tokenization are repeated for the complete history whenever an ordinary Claude Messages API request is sent. Turn fifty therefore reprocesses everything that turns one through forty-nine already contained. Narrowing most of that effort to the new turn makes requests lighter and holds time to first token lower and more even as the exchange lengthens. The beta feature that does this narrowing is the message thread, a short-lived copy of the conversation held by the server.